**Q: I thought only web searches used up my Claude allowance and pasting a URL was free. Is that right?**

That's mistaken: both count. In the Claude apps, usage of web search and usage of web fetch each go toward your usage limits. Web fetch is the feature that retrieves a page's content when you give Claude a specific URL with "Web search" toggled on. On a free Claude account, where limits reset every five hours, asking Claude to analyze or summarize a linked long article pulls the entire article into the context window. That can consume a significant portion of your limit. Summarizing a 10,000-word article uses substantially more context than a regular web search query.